Sixty-four thousand tokens and a streamed response: that pairing is the minimum recommended setup for compaction summaries in one specific case on Claude Opus 5.6. Compaction is the Claude API beta feature in which the model writes a summary of the conversation, and 16,000 is the usual lower bound for `max_tokens` (`maxTokens` in Java and PHP, `MaxTokens` in C# and Go). The case that needs 64,000 or more, plus streaming, is a request whose effort level, `output_config.effort`, is `max` or `xhigh`.